The parcel-locker API that a laundry pickup service depends on goes down a few times a month. The service's Claude assistant, built on the Messages API with a hand-written tool loop, calls that API through a `reserve_locker` tool. The developer's workaround is to return the text "oops, failed" as if it were an ordinary result.

Claude Platform has a dedicated mechanism: errors in handling tool calls are dealt with using `is_error`. It belongs to the same job as parsing `tool_use` blocks (Claude's tool calls) and formatting `tool_result` responses (what the code sends back), so a manual loop uses `is_error` for the locker failure in place of an improvised string.

A developer who has no need for human-in-the-loop approval, custom logging or conditional execution can adopt the SDK tool runner instead. It is in beta on every model and handles error wrapping automatically.